**Is fast mode guaranteed once we self-host Claude Managed Agents?**

*I assumed the feature list was decided entirely by the server software. Does it matter which backend serves the model?*

It matters. On a self-hosted Claude Managed Agents server, features such as web tools and fast mode also depend on your inference provider, meaning the service that your server calls to run the model. Installing the server doesn't settle whether those features work for your agents, so confirm what your provider supports before you build on them.

Web tools carry a second condition as well. They are off after you install the server and need a server setting, in addition to depending on the inference provider.